**Why Claude Desktop asks about a merged project again**

Being asked once more about a project you already merged in Claude Desktop on third-party (3P) depends on where the new import comes from. Normally, repeat imports from the same source land directly in the existing project, without files for the former duplicate. The question returns when importing from a folder you added. It also returns for a Claude Desktop export, meaning an export file from another device, and the way to avoid it there is to click **Import as my own** on each import.